**Q: What model ID strings do I use for the newest Claude models? Do I need a separate lookup table for each cloud?**

On the Claude API, the IDs are:

| Model | ID |
| :-- | :-- |
| Claude Fable 5.2 | `claude-fable-5-2` |
| Claude Opus 5.6 | `claude-opus-5-6` |
| Claude Sonnet 5.6 | `claude-sonnet-5-6` |
| Claude Haiku 5.5 | `claude-haiku-5-5` |

One table covers most platforms. These same four strings are the IDs on Microsoft Foundry, on Claude Platform on AWS, and on Claude Models on Google Cloud in both its Google managed and Anthropic managed forms. Amazon Bedrock is the exception and has its own format, for example `global.anthropic.claude-opus-5-6`. Note that the version numbers use hyphens, so 5.6 is written `5-6`.